Every month, the operations lead at an airline catering company emails all staff: "Whose Claude chats carry a kitchen code we don't recognize?" Few people reply. The spend in question sits in a row whose chat and session tag, `tags.claude_apps`, starts with `anthropic:unknown`.

One more request to the Usage and Cost Analytics API (beta, header `analytics-usage-cost-2026-08-24`) replaces the mass email. The developer makes two changes to the existing report:

1. Add a filter on the text that the row shows.
2. Group by `actor` instead of by the tag.

The result shows who to ask for the correct kitchen code. Those people are the right ones to contact because of how the text arises: the API shows it when a member's Claude app sends a value that matches none of the tag's values.